A veterinary clinic's assistant needs to read lab results that arrive as PDF files. The first prototype copies text out of each file by hand and pastes it into the prompt, losing the tables along the way.

Claude's PDF support removes that step. In a Messages API request, the file travels as a content block with `"type": "document"`, and the block's `source` says where the PDF comes from. There are three kinds: a URL, base64-encoded data placed in the request, or a `file_id` obtained by uploading to the Files API.

The platform settles which kinds are on offer. Amazon Bedrock, for instance, takes base64 only. Within what the platform allows, the developer picks by the file's location, its size and how often it is reused. Lab results stored on the clinic's own disk fit base64.